The Model Context Protocol (MCP) Skills Extension, SEP-2640 (created 2026-04-23, Final status), lets a skill hold more than its required `SKILL.md`. A skill is a directory that gives an agent workflow instructions, and it MAY contain additional files and subdirectories. References, scripts, examples, and assets are the kinds of content named. These extras are optional, and each file that is present is exposed as an MCP resource.